**Planning for a report that still precedes a `wait` call**

Text followed by a `wait` call remains possible in any async tools application on the Claude Messages API, and on some models such text can come back in an empty `thinking` block. Two measures make it more likely that the reply or report arrives: a tool that messages the user, and the recommended wording for answering a `wait` call. They carry no guarantee. An application on Claude Fable 5 gets less help from the second measure, the recommended wait-answer text, than it would on the other models.